An automatic resume on an Anthropic Ruby SDK message thread (beta) continues a turn that stopped early. After one fails, or after you leave its stream, trying again starts the call over, so output is billed again and tools can run again. The thread keeps that call's container, and its `system_` and `tools` if the call created the thread. Pass its other params again, or the thread's own are used. If the call started that container, use `thread.update` before trying again to set `container` to `nil`, or to just its `skills` if it has any.